Customers of a flat-pack furniture helper send photos of half-built shelves, and on some turns the app changes how the model may pick among its parts-lookup tools. The developer worries that every photo or setting change means paying again to cache the large tool list and the assembly manual in the system prompt.

On the Claude API, prompt caching keeps tools, system and messages in separate tiers. Changes to message content never touch the cached tools and system prompt. Changes to images and to `tool_choice` behave the same way: they cost only the messages cache.

The helper can therefore set `tool_choice` differently on each request while the tool definitions and the manual stay cached. The cost is not zero in a long chat, since a `tool_choice` or image change still invalidates the cached conversation history.